Gift Finder by Supraise, a gift-finding plugin in the Claude marketplace, gives the user two ways to send a gift, according to its listing. The gift can go out a single time, or the user can set up a recurring surprise. Review and payment are done by the user, and both take place on Supraise.